Sofia tries to take Claude's Linear access away from one Slack channel, but the connector's page won't let her remove the credential there. Trying to give that same credential to a new channel fails too. A fellow admin mentions that he packaged Linear together with Datadog when he set things up.

The packaging is the cause. In Claude Tag, a bundle is a group of access, such as several connectors, that is attached to places together. When a bundle holds a connector's credential along with other access, **Assign access** on the connector's page can't add that credential to a place or take it off one.

Sofia can confirm this in the **Access from** table, where the **Set by** column names the bundle instead of reading **Here**. A bundle's places are listed under its own **Where it applies**.